`ant apply`, in the claude-quickstarts OpenShell demo for Claude Managed Agents, reads two files. The agent comes from `agents/openshell-demo.md`, whose frontmatter is the configuration and whose prose is the system prompt, and the environment comes from `environments/self-hosted.yaml`. The command shows its plan, creates both resources once approved, and records their IDs in `claude-lock.json`. Running it again after an edit to the agent file publishes a new version of the same agent. The quickstarts repository ignores the lockfile, but it should be committed in a project of one's own.

```sh
ant apply .
```